All a paralegal has is a spreadsheet exported from the acquired company's contract system. It shows agreement names and the other parties, and few rows include any clause language. She wonders whether it is enough to start.

It is. The `--contracts` mode of the integration-management skill, part of Anthropic's claude-for-legal corporate-legal plugin, accepts a manually uploaded list. The upload can be a CSV or Excel export from a contract management system, the Material Contracts schedule from the purchase agreement's disclosure schedules, or a list prepared by hand. Only two columns are required: Contract Name and Counterparty. Contract Type, Annual Value and Assignment Clause text are helpful but optional.

For each row that lacks assignment clause text, the skill tells Claude to set `assignment_mechanism` to "not_reviewed" and flag the contract for follow-up.